Getting an agreement signed electronically involves several steps: a document is generated from a template, signature fields are placed on it, it is routed to the people who sign, and its status is monitored. The Claude marketplace lists a plugin that covers each of these steps, from creating an agreement through sending and tracking it. That e-signature plugin is called Propper.